# Reviewer's checklist for a plan that removes Managed Agents resources

Use this checklist before approving `terraform destroy` on a configuration that manages Claude Managed Agents with the Anthropic Terraform provider. The `anthropic_beta_*` types below call beta APIs.

**Does the list include an `anthropic_beta_agent`?** The agent will be archived permanently, and its deployments will be archived along with it. Ask whether any deployment has to survive. If one does, it must be moved to a new agent before the destroy runs.

**Does it include an `anthropic_beta_deployment`?** Archiving is permanent here too, and the deployment's schedule ends.

**Which resources are deleted outright?**

- `anthropic_beta_environment`: the environment.
- `anthropic_beta_vault`: the vault.
- `anthropic_beta_vault_credential`: the credential.
- `anthropic_beta_memory`: the memory document.
- `anthropic_skill`: the skill and every one of its versions.
- `anthropic_beta_memory_store`: the store, except when it is archived.

Confirm in particular that nobody relies on an older version of a skill, because no version is left behind.

**Is deletion protection on?** Some resources have it, and it is enabled by default. While it is on, `terraform destroy` stops with an error and does none of the archiving or deleting described above.

**Who runs the command?** On the Claude API, a login acts with the role of the person who signed in. Destroying agents, deployments, vaults, vault credentials, or environments takes at least a developer role, as does creating or changing them. The role can be held in the organization or in the workspace that the login acts in, and in that workspace, Workspace Limited Developer counts. A person with a user or billing role can read those resources, but the API refuses the destroy.